**Q: I did the recommended thing and put a back end between my web app and the Claude API. It's a thin proxy that relays whatever the page sends. Anything wrong with that?**

Yes: relaying the request unchanged keeps the browser's `Origin` header, and the Claude API treats a request forwarded that way as a browser request, even though your server sent it.

The browser rules then apply. The request needs the `anthropic-dangerous-direct-browser-access: true` header to be accepted, and organization or workspace settings that block browser requests can still reject it with a 401 `authentication_error`.

Change the back end so it creates a new request to the Claude API for each incoming browser request. Server-side HTTP clients normally don't add `Origin`, and the browser rules apply only to requests that include it.